An auction house's cataloguing tool had been extracting lot details without trouble. Then a colleague swapped in a richer record layout generated by another system, and now no reply text arrives at all: each call ends in HTTP 400.

The tool uses Claude structured outputs, which make the response follow the JSON schema passed in `output_config.format`. Not every schema feature is supported, and a schema that includes an unsupported one makes the Claude API return a 400 error. The repair is in the schema: take the unsupported features out before the request is sent.

While editing, the developer should confirm that every object sets `additionalProperties` to `false` and that no keywords from outside JSON Schema remain. In Python, `transform_schema()` from the `anthropic` package can move constraints the API doesn't support into field descriptions.